A weekly consistency check at a trivia-night question generator flags an error. A closed environment on Claude Platform still names a pub chain whose record was removed last month, and the developer starts searching for a way to blank the reference.

Nothing is broken, and no call will blank it. The record was a user profile, and the environment is an archived workspace that had the profile attached. After the profile is deleted, each such archived workspace still shows the deleted ID in its `user_profile_id` field, and that value can't be cleared.

The lingering ID doesn't mean that the delete failed. A direct test is `GET /v1/user_profiles/{id}`, because the user profile endpoints return a `404` for a deleted ID. The developer should change the check so that an archived workspace pointing at a deleted `uprof_` ID counts as expected.